**Q: Can my MCP server read the client's capabilities and protocol version from the first request and reuse them for the rest of the connection?**

It can't. The Model Context Protocol (MCP) specification 2026-07-28 says servers MUST NOT rely on prior requests over the same connection to establish context such as capabilities, protocol version or client identity.

Every request supplies this metadata in its own `_meta` field, the property MCP uses to let clients and servers attach additional metadata to their interactions. Your server should take the capabilities, version and client identity from the `_meta` of the request it is currently processing. This follows from MCP being stateless: each request carries all the information needed to process it, and the server handles each one independently.